**Q: `enduserAttribution` or `endUserAttribution`? Claude Desktop is recording a config warning.**

Use `endUserAttribution`, with a capital U. Claude Desktop v1.25927.0 (2026-08-04) renamed the end-user attribution key from `enduserAttribution` to this corrected spelling.

The lowercase form was not removed. As of that release it was still accepted, but it began recording a configuration warning, which matches what you are seeing if your configuration has the old spelling. Change the key in your managed configuration to `endUserAttribution` to stop using the name that triggers the warning.